`$.ui.selection()` is a call for Claude Code mods, which are plugins that may modify deeper behavior. It was added in Claude Code 2.1.288. The call returns the text that the user last selected in fullscreen mode. When the selection lies within one transcript row, it returns that row as well.

```
$.ui.selection()
```